A user who realizes the agent is working on the wrong task wants it halted and then pointed elsewhere. In a TypeScript app on Claude Managed Agents (beta), the new instruction needs its own `user` event, since the agent does not see the stop signal as a message and simply halts. At a budget pause the signal has no effect. The halt itself is a `user.interrupt` event:

```ts
await client.beta.sessions.events.send(sessionId, { events: [{ type: 'user.interrupt' }] });
```